**Deploying a legal agent headlessly with the plugin's own prompt**

To run a Claude for Legal workflow headlessly while keeping the system prompt and skills its plugin uses, the repository provides a template that points to those same files. Deployment ends with the orchestrator being POSTed to `/v1/agents`, after file references have been resolved, skills uploaded and leaf-worker subagents created. `scripts/deploy-managed-agent.sh` performs that sequence. The templates it works from, each an `agent.yaml` with steering examples and depth-1 subagents, are the cookbooks in `managed-agent-cookbooks/<slug>/`.